Activity Feed retention in Anthropic's Compliance API runs independently of an organization's content retention policy. The feed, which logs who did what and when, holds 6 years of organization activity. Chat, file, and project content is governed by a different rule set: it follows the retention rules configured for the organization, which are indefinite by default. That content can also disappear earlier than the configured rules would require if a user deletes it sooner.